**Q: Doing a go/no-go review for Enterprise Frontier Safeguards. What are the restrictions I should list?**

Enterprise Frontier Safeguards (EFS) is in beta, is open only to eligible organizations, and carries three limits:

1. It is for your organization's internal use only, unless Anthropic approves your company to offer EFS to your customers.
2. An organization that has HIPAA readiness turned on can't get it.
3. Some Anthropic access programs can't be combined with it.

The Cyber Verification Program is compatible, so it doesn't count against you on the third point. For any other program, tell your Anthropic account team or Anthropic support which ones your organizations use.